Steve Corfield, global head of business development and partnerships at Anthropic, spoke about Bain & Company's adoption of Claude in the August 25, 2026 partnership announcement. He said: "More than 7,000 Bain employees were actively using Claude within weeks of the firm-wide deployment. The speed and breadth of that adoption signal what's possible when the right technology is paired with the expertise to deploy it effectively, and that's exactly what this partnership delivers for Bain's employees and clients."